**Two ways to start a fix in Sentry autofix: command line and webhook**

The Sentry autofix quickstart in `anthropics/claude-quickstarts` is a Hono-based Node server that gives each Sentry issue its own Claude Managed Agents session. A fix can be triggered by hand or by Sentry, and both triggers follow the same path through `src/fixer.ts`.

| | Command line | Webhook |
|---|---|---|
| Trigger | `npm run fix -- <SHORT-ID>` | Sentry posts a signed `issue` / `created` delivery to `/webhooks/sentry` |
| Gatekeeping | No webhook involved | `src/app.ts` does an HMAC check and accepts `issue.created` only |
| Order of setup | First | Only once the command-line path works |
| Extra configuration | An issue's short ID | An internal integration and `SENTRY_CLIENT_SECRET` in `.env` |

**Command line.** With `demo-app/` copied into a GitHub repository of its own, the user launches it with `npm start` and runs `npm run break` there to produce an error. The new issue's short ID can be found in Sentry or through the Sentry plugin for Claude Code. Passing it to `npm run fix --` in the quickstart starts the session. Expect a few minutes per fix; Seer, Sentry's root cause analysis, can take five on its own.

**Webhook.** In Sentry, the user opens Settings > Developer Settings > New Internal Integration, enters `<tunnel>/webhooks/sentry` as the webhook URL and checks `issue` under Webhooks. A disabled `issue` checkbox signals that the integration has no read permission on issues and events, which has to be granted under Permissions first. The integration's Client Secret becomes `SENTRY_CLIENT_SECRET` in `.env`, and `npm run dev` starts the server.